**I told Claude my name in one API call, then asked "What's my name?" in a second call from my TypeScript app, and the name wasn't known. Doesn't the Claude Messages API remember earlier calls?**

It doesn't: the Claude Messages API is stateless. An ordinary call to `client.messages.create` works from what you send in that request, so a multi-turn conversation means sending the full conversation history every time. Your second call should contain the user message giving the name, the assistant's reply, and then the new question, all in the `messages` array.

The exception is a message thread: if you use one, resending the full history is not required. Without a thread, keep the history in your own code and extend it after each turn.